Extended thinking is deprecated, and under it interleaved thinking (Claude reasoning between tool calls) needs a beta. The Messages API header for that beta is:

```text
interleaved-thinking-2025-05-14
```

Two models depend on this route. Claude Opus 4.5 and Claude Haiku 4.5 interleave only when they use the deprecated extended thinking together with the beta, so neither piece is enough without the other.